Last month, Sofia's routine for Claude to write grant summaries was approved for her whole nonprofit. Yesterday she corrected a funder's name in it, but coworkers report that they still get the old wording.

The routine is a published skill: a workflow she created and handed to her organization's library with "Publish to org," which is available on Claude Team and Enterprise plans. Once published, a skill is managed by the organization. To update it, Sofia publishes again by opening the skill in Customize > Skills and clicking "Publish to org."

The new version goes through the same review as the first one did. Everyone who uses the skill stays on the approved version until the update is approved. A shared skill behaves differently, since its recipients automatically get the creator's updated version at next use.